`build-mcp-server`, the front-door skill of Anthropic's `mcp-server-dev` plugin, asks four things before it recommends how to build an MCP server. It asks what the developer is connecting to, who will use the server, how big the action surface is, and whether in-chat UI is needed. The answers determine which of its four build paths it recommends.